**Why is `workspace_id` null on every row I get from Claude's usage analytics? I only asked to group by model.**

That is the expected result: in the beta Usage and Cost Analytics API, a dimension is filled in only when you group by it, and the rest are returned as `null`. Add `workspace_id` as a second dimension:

```
GET /v1/organizations/analytics/usage?starting_at=<start>&group_by[]=model&group_by[]=workspace_id
```

A request can carry up to five `group_by[]` dimensions. Examples include `model`, `workspace_id`, `api_key_id`, `service_tier`, `product` and `actor`, and grouping works on `/v1/organizations/analytics/cost` too.

If you send this with curl, pass `--globoff`, which the `[]` in the parameter names requires, along with the header `anthropic-beta: analytics-usage-cost-2026-08-24`.